`@` mention typeahead, the suggestion list shown while typing an `@` mention in Claude Code, started including named subagents in version 2.1.89 (April 1, 2026). Another input change came with that version: pasting `!command` into an empty prompt enters bash mode, which matches the behavior of typing `!`.